Gareth writes technical manuals and rarely uses a terminal. He ran the Claude Code installer, watched it finish, and can't tell whether anything happened.

One command settles it. He opens a new terminal window, rather than reusing the one where the installer ran, and types:

```bash
claude --version
```

A working Claude Code installation answers with a version number such as `2.1.211 (Claude Code)`. His own number may differ.

Should the terminal reply with `command not found` or `not recognized`, the next step is to verify his PATH, the list of folders in which the terminal looks for commands. Any other error belongs to Claude Code's general installation and login troubleshooting. For a more detailed check of the installation and configuration, `claude doctor` is the follow-up command.